**Minimum SDK versions for per-session file listing?**

*We pin dependencies across a Python service and a TypeScript service. Both will fetch outputs from Claude Managed Agents sessions. What floor should I set?*

Set `anthropic` to 0.92.0 or later for Python, and `@anthropic-ai/sdk` to 0.88.0 or later for TypeScript. Fetching a session's outputs relies on `scope_id`, the `files.list` parameter that filters by session ID, and releases older than those don't type it.

Upgrading does not remove the header requirement. The filter still needs the `managed-agents-2026-04-01` beta header, which the beta files namespace does not add for you. In TypeScript, pass `betas: ["managed-agents-2026-04-01"]` alongside `scope_id` on `client.beta.files.list`.